**Q: My users' Zoom access tokens die after an hour. I believe I should renew them with the refresh token and always keep the newest one I have. Am I on the right track?**

You are. The zoom-oauth skill in the partner-built Zoom plugin states that access tokens in the user authorization flow expire after 1 hour and that the app should always use the latest refresh token for the next request. The renewal call uses the `refresh_token` grant type with Basic client credentials:

```bash
POST https://zoom.us/oauth/token?grant_type=refresh_token&refresh_token={REFRESH_TOKEN}

Headers:
Authorization: Basic {Base64(ClientID:ClientSecret)}
```

If the refresh token itself expires, the skill's instruction is to redirect the user to the authorization URL and restart the flow.